**Q: What happens in smb-onboard if my site uses a font that isn't on Google Fonts?**

Claude is told to skip it and keep the house default font, without comment. In Anthropic's Small Business plugin, the smb-onboard skill applies a font-family declared on the owner's website only when that font resolves on Google Fonts. If it does not resolve there, the skill's website-research reference says to fall back silently to the house default. It adds two prohibitions: never fight the CSP (content security policy) to get the font in, and never show a broken font as if it worked.